A sports-statistics site uses a Claude agent to write a match report file after each game. Now and then the Go worker finds no report, though the agent has stopped working, and a manual check moments later shows the file is there.

This is expected timing in Claude Managed Agents. After a session (one run of the agent) goes idle, its output files can take a few seconds to be listed. A missing file on the first look calls for a retry of the listing. In the Anthropic Go SDK, repeat this call after a short pause and iterate over the result again:

```go
files := client.Beta.Files.ListAutoPaging(ctx, anthropic.BetaFileListParams{
    ScopeID: anthropic.String(session.ID),
    Betas:   []anthropic.AnthropicBeta{anthropic.AnthropicBetaManagedAgents2026_04_01},
})
```

`ScopeID` holds the session ID and `Betas` carries the Managed Agents beta. The worker should report a failure only after its retries still turn up no report.